**Q: Running commands in the "Claude with Amazon Bedrock" MCP chatbot: is that the @ thing?**

No, commands use a slash. In the CLI chatbot that you build in the Claude Academy course "Claude with Amazon Bedrock" to learn the Model Context Protocol (MCP), users execute a command by typing a forward slash followed by the command's name:

```
/command_name
```

Here `command_name` is a placeholder for the name of the command you want to run. The `@` symbol serves a different purpose in the same chatbot: `@doc_name` mentions a document, and typing `@` in a prompt lists the documents that are available.